**`multiagent.advisor` in Claude Managed Agents**

`advisor` is a member of an agent's `multiagent` block in Claude Managed Agents (CMA). It gives the agent's sessions an advisor, a model that provides advice. The member's value has a `type` of `enabled` and names the advisor's model, shown here with the model left as a placeholder:

```
{"type": "enabled", "model": ...}
```

This configuration differs from the Claude API's beta advisor tool, which is declared as a tool definition in `tools`.